A report on Security posture attestations may need to show the value before each change and the day on which the attestation is due to end. In Anthropic's Compliance API, `org_security_control_attestation_updated` activities in the Activity Feed carry both. The earlier value (`accepted_risk`, `completed`, or `control_failed`) is in `previous_status`, which an activity whose `action` is `attested` does not have. The end day, a UTC day in ISO 8601 date form, is in `review_date`; expect no such field after a clear or after a save without an end date.